**Advisor `model` values for 5.2 executors**

The advisor's `model`, set in the definition of the advisor tool (in beta), names the model that advises the executor, the model running the request. When the executor is Claude Fable 5.2 or Claude Mythos 5.2, only two values are accepted: `claude-fable-5-2` and `claude-mythos-5-2`. A Claude Fable 5.1 or Claude Mythos 5.1 advisor returns a 400 error. Changing this value edits `tools`, so make the change in new conversations.